Half the staff at a regional retailer read email and the other half only watch the company messaging channel. The Claude Enterprise admin, Mei, has to tell both that the merchandising team gets unified Claude (chat and Cowork in one experience) ahead of everyone else.

The announcement template in the Claude Enterprise end-user rollout kit comes in two forms: an email, and a shorter version for an internal messaging tool. The email's subject line is "Chat and Cowork are becoming one Claude on [date]", and it carries two dates in the line "[Pilot group or team] starts on [date]. Everyone else follows on [date]." Mei fills in the blanks and sends it a few days before each group gets access.

The kit doesn't apply where an organization uses zero data retention for Claude Code, the HIPAA-ready configuration, or customer-managed encryption keys, since unified Claude isn't yet available there.